**Q: Why would `updateSettings()` reject in the TypeScript Agent SDK? And can I use it to remove a value I saved earlier?**

The `Query` object's `updateSettings()` method, which writes one setting to a file on disk, rejects in three situations:

- **The request carries another key.** `"localSettings"` allows only `outputStyle`, and `"userSettings"` allows only `effortLevel`.
- **The session runs over a remote transport.**
- **The session's `settingSources` exclude the source you named.** A session whose `settingSources` leave out the local settings, for example, rejects a `"localSettings"` write.

Also confirm your version if you use `"userSettings"`, since that source requires TypeScript SDK v0.3.277 or later.

As for removal, the answer is no. Deleting a key isn't supported by `updateSettings()`; it only writes a string value for the allowed key.